**Reversible for deployments, permanent for sessions**

Lifting a spend cap is a one-way step on a Claude Managed Agents (beta) session, while on a deployment you can lift it now and restore it afterward. The request that lifts it sends a null budget, `"budget": null` in JSON. From the CLI that is `--budget null`. Python uses `budget=None`, Ruby `budget: nil`, TypeScript `budget: null` and C# `Budget = null`. Java calls `.budget(Optional.empty())` and Rust calls `.budget(Nullable::Null)`. Go passes `Budget: param.NullStruct[anthropic.BetaManagedAgentsBudgetLimitParam]()`, and PHP passes `requestOptions: ['extraBodyParams' => ['budget' => null]]`.